When the Claude API rejects a model call because the organization or workspace must have data retention enabled, a developer who accepts retention can send the call from a suitably configured workspace. The choice affects all of that workspace's traffic, since requests to any model are covered and not only those to the model with the requirement. The configuration needed is a workspace with 30-day retention enabled.